Before class, Ms. Delgado, a high school physics teacher, wants one small working example that asks Claude a question from Python and that students can read from top to bottom.

The basic request from the Claude Academy course "Building with the Claude API" fits. It uses the Anthropic Python SDK (`anthropic<1`), with the API key stored in a `.env` file as `ANTHROPIC_API_KEY`:

```python
from dotenv import load_dotenv
load_dotenv()

from anthropic import Anthropic

client = Anthropic()
model = "claude-haiku-4-5"

message = client.messages.create(
    model=model,
    max_tokens=1000,
    messages=[
        {
            "role": "user",
            "content": "What is quantum computing? Answer in one sentence"
        }
    ]
)
```

The call to `client.messages.create()` is complete because it supplies all three required parameters. `model` names the Claude model, `max_tokens` caps the response at 1000 tokens, and `messages` carries a single user message. Running it returns a response object with the generated text and metadata about the request.